# One request, three branches: the core cycle of a Claude async tool loop

With async tools, an application on the Claude Messages API can answer a slow tool call with a *running result* and deliver the final output later as a *late result*. Only certain models support the feature, and the SDK's tool runner does not, so Anthropic's Python tutorial program calls the API directly inside `while True`:

```python
while True:
    response = client.messages.create(
        model="claude-opus-5-6",
        max_tokens=1024,
        tools=tools,
        messages=messages,
    )
    for block in response.content:
        if block.type == "text":
            print(block.text)
    if response.stop_reason not in ("tool_use", "end_turn"):
        print(f"Claude stopped early: {response.stop_reason}")
        return
    calls = [block for block in response.content if block.type == "tool_use"]
```

Every pass sends the history, prints the text, inspects `stop_reason` and gathers the `tool_use` blocks. What follows falls into three branches.

**An unexpected stop reason.** Only `tool_use` and `end_turn` let the pass go on. A value such as `max_tokens` produces the line `Claude stopped early: max_tokens`, and the function returns. That response never enters `messages`.

**No tool calls.** An empty `calls` list doesn't prove that the work is done, because a turn can end while a background call is still running. The program stores the response and waits up to `MAX_IDLE_SECONDS = 1800`, which is 30 minutes. If a call finishes, the late results are added and the next pass begins. If nothing arrives in time, or nothing was running, the loop exits.

**One or more tool calls.** Each call gets a first result, chosen by tool name. A name that the program doesn't recognize is answered too, with a failure:

```python
{
    "type": "tool_result",
    "tool_use_id": call.id,
    "content": f"Unknown tool: {call.name}",
    "status": "failed",
}
```